Mei-Ling gave her runners a 20-minute delay before shutdown and noticed that they often use all of it, even when the analysts on them left for lunch long ago.

She operates a Claude Code self-hosted environment (public beta on Team and Enterprise plans) with `--defer-shutdown-max-min 20`, a flag that requires Claude Code v2.1.238 or later. For the first `n` minutes after the first stop signal, the runner serves its sessions normally and still enforces `--startup-timeout-min` and `--kill-session-after-min`. Idle sessions stay on the runner unless `--release-idle-session-min` is also set. With that flag, the runner releases any session whose user has been idle that long, except a session that the operator holds.

```yaml
- --defer-shutdown-max-min
- "20"
- --release-idle-session-min
- "5"
```

A released session resumes on a fresh runner when its user sends their next message, and the old runner exits 0 once no sessions remain on it.